This `subscriptions/listen` request, in Model Context Protocol (MCP) version 2026-07-28, opens a long-lived channel on which the client hears about tool list changes and updates to one resource. `_meta` carries the protocol version, client info and client capabilities. Inside `notifications`, `toolsListChanged` opts in to tool list changes and `resourceSubscriptions` names the resource URI.

```json
{
  "jsonrpc": "2.0",
  "id": "listen-1",
  "method": "subscriptions/listen",
  "params": {
    "_meta": {
      "io.modelcontextprotocol/protocolVersion": "2026-07-28",
      "io.modelcontextprotocol/clientInfo": {
        "name": "ExampleClient",
        "version": "1.0.0"
      },
      "io.modelcontextprotocol/clientCapabilities": {}
    },
    "notifications": {
      "toolsListChanged": true,
      "resourceSubscriptions": ["file:///project/config.json"]
    }
  }
}
```